**Planning question: we have 14 MCP server logins and 9 plain API keys. I'd like to drop them all into a single vault. OK?**

That's 23 credentials, which is three too many. A vault, the credential store in Claude Managed Agents (beta), holds a maximum of 20 credentials. The limit applies to all credential types, so MCP credentials (identified by `mcp_server_url`) and environment-variable credentials (identified by `secret_name`) fall under the same cap of 20 per vault. Divide the set across two vaults, for example the 14 MCP credentials in one and the 9 API keys in another. Decide which vaults a session needs up front, since `vault_ids` can be set when the session is created but not through a session update.